**Claude's blocked list for MCP App downloads**

Claude's blocked list is a set of file extensions that Claude won't accept from an MCP App, an MCP server's interactive UI that renders inside Claude. It applies to files sent with `app.downloadFile`, the call from `@modelcontextprotocol/ext-apps` (1.1.2 or later) that saves a file to the user's device. When a file's name ends in an extension on the list, Claude refuses that file. The list includes programs, installers, shortcuts, and some script types. The name in question comes from the last path segment of the item's `uri`, as in `file:///report.csv`.